A team that wants Claude to follow its own workflow on the Claude API can package that workflow as a custom Agent Skill, a bundle of instructions and resources. Anthropic's pre-built Skills are simply referenced by `skill_id`, but a custom one has to be created and uploaded first. The route for doing so is the set of `/v1/skills` endpoints, known as the Skills API.